# Code review: error handling in a Python Claude Agent SDK worker

In this submitted code, `run_turn` is the application's own function, which calls methods on the client:

```python
client = ClaudeSDKClient()
try:
    await run_turn(client)
except ProcessError as e:
    log.error(e.stderr)
except ResultError as e:
    log.error(e)
```

**Comment 1: the client never connects.** A `ClaudeSDKClient` method called before connecting, or after disconnecting, raises `CLIConnectionError` with the text `Not connected. Call connect() first.` Add `await client.connect()` ahead of every other client method, or use `async with ClaudeSDKClient() as client:`, which connects on entry.

**Comment 2: the second clause is unreachable.** `ResultError` is a subclass of `ProcessError`, so the first clause catches both. Separate handling requires `except ResultError` to come first.

**Comment 3: `e.stderr` tells you nothing.** The SDK raises `ProcessError` when the Claude Code process exits with a nonzero code, and the message looks like this:

```
Command failed with exit code 1 (exit code: 1)
Error output: Check stderr output for details
```

The second line is fixed text, and the same fixed text fills the `stderr` attribute. Log `exit_code`, which carries the code. To see what the CLI really wrote, pass a `stderr` callback in `ClaudeAgentOptions` and log what it receives.

**Comment 4: say what each branch means.** With the clauses reordered, the `ProcessError` branch sees only bare process errors, where the CLI exited without reporting an error result.

Revised structure:

```python
try:
    async with ClaudeSDKClient() as client:
        await run_turn(client)
except ResultError as e:
    log.error("CLI reported an error result: %s", e)
except ProcessError as e:
    log.error("CLI exited with code %s", e.exit_code)
```